An old documentation site is full of outdated product specs, and Grace, who administers Claude Desktop for a hardware company, wants Claude to stop fetching pages from it. Support staff use chats, project managers use tasks, and engineers use Code sessions, so she expects to need a separate rule for each group.

One entry covers all three. For third-party (3P) deployments, Claude Desktop v20.24353.0 (2027-01-05) made domain entries in `disabledBuiltinTools` apply to web fetch in chats, tasks, and Code sessions alike. An entry has this form:

```
WebFetch(domain:example.com)
```

Grace replaces `example.com` with the old site's domain and adds the entry to `disabledBuiltinTools`. She also rereads the entries of this kind already in the list, since from this version they reach all three kinds of work.